**Q: I assume the `model-check` command in Claude Cookbooks crawls the whole repository looking for outdated model names. Will it catch an old ID in a file my PR doesn't touch?**

No, that assumption is mistaken. The `model-check` command, defined in `.claude/commands/model-check.md` in anthropics/claude-cookbooks, limits Claude to the changed files named in the prompt. Its first instruction, marked IMPORTANT, says: "Only review the files explicitly listed in the prompt above. Do not search for or review additional files."

An outdated Claude model ID in a file that isn't on that list is out of scope, and Claude is told not to go looking for it. The review covers model usage in the specified changed files only.